Connectors let Claude Cowork work directly with a user's systems, which makes Cowork more powerful. They are set up inside Cowork by navigating to Customize → Connectors. Permissions and access stay under the user's control. Connecting tools is one of the setup steps before a task such as drafting a PRD (product requirements document), along with trying a plugin and setting a working folder.